Three colleagues at a design agency message Grace, the agency's technical lead, with the same complaint: Claude says it can't use the browser from their terminals. She has each of them run `/chrome` in the affected Claude Code CLI session, and each reads back a different `Status` line.

That line describes the state of the Claude in Chrome integration, which supplies the `mcp__claude-in-chrome__*` browser tools, and each value has its own fix:

* **Not connected**: select "Reconnect extension" in the `/chrome` menu. If the extension still doesn't connect, move on to detection checks, such as confirming that it is enabled in `chrome://extensions` and that Chrome is running.
* **Not enabled in this session**: select "Reconnect extension" too, then follow the message that appears under the menu.
* **Turned off in /mcp**: run `/mcp`, select `claude-in-chrome`, then select **Enable**.

The third colleague's fix is the only one that happens outside the `/chrome` menu.